**Can I keep building on `/v1/experimental/improve_prompt`?**

*An internal script of ours calls the Claude API's experimental endpoints to generate and polish prompts. Safe to depend on?*

No. The experimental prompt tools APIs have a retirement date of August 17, 2026, the same day access to the legacy Workbench in the Claude Console ends. The retirement, announced July 17, 2026, covers all three endpoints, for generating, improving, and templatizing prompts:

```
/v1/experimental/generate_prompt
/v1/experimental/improve_prompt
/v1/experimental/templatize_prompt
```

Once they are removed, any request to them returns an error, so a script that calls one of these paths needs that dependency taken out.